Account memory and project memory follow different retention rules in the new unified Claude experience (Chat and Cowork unified) on Enterprise plans. Account memory is covered by the organization's custom data retention setting for chats. Project memory is deleted when its project is deleted, including when the project data retention period causes that deletion. Custom data retention doesn't cover the memory of members who have left the organization.